Weekly active users of a scheduling product fell last month, and the engineering lead has been asked why. The headline number shows that something changed but gives no hint where to look.

Anthropic's metrics-review skill, in the product-management plugin of the knowledge-work-plugins repository, keeps a layer for this: L2 or diagnostic metrics, the detailed measures used to investigate changes in the top-level L1 health indicators. It lists five kinds. Funnel conversion is checked at each step. Feature-level usage and adoption shows which parts people use. Segment breakdowns split results by plan, company size, geography or user role. Performance metrics cover page load time, error rate and API latency. Content-specific engagement shows which features, pages or content types drive engagement. The engineering lead can start with error rate and latency, then check whether one plan or region accounts for the drop.